**How approvals at a Claude Code permission prompt are reported**

Approving a tool call at a Claude Code prompt counts as an accept, and the `source` attribute of the `claude_code.tool_decision` telemetry event records which kind of approval it was. A plain one-time "Yes" yields `"user_temporary"`, as does the option on a file edit or read prompt that allows access until the session ends. Picking "Yes, and don't ask again" writes an allow rule into the user's personal settings and yields `"user_permanent"`. When the decision came from a `PermissionRequest` or `PreToolUse` hook instead, the value is `"hook"`.